Paying the regular input token price on the entire history, request after request, is what the Claude Messages API does by default. Appending operator instructions as `role: "system"` entries in `messages` does not change that, because such entries only leave an existing cached prefix intact and there is none yet. Caching begins when the request opts in, either with an explicit breakpoint or automatically with this top-level argument in the Python SDK:

```python
cache_control={"type": "ephemeral"}
```

Both routes use the `cache_control` field, and the conversation must also reach the minimum cacheable prompt length.